# How to start a Model Context Protocol SEP file

A SEP is a written proposal stored in the Model Context Protocol (MCP) specification repository. These steps follow SEP-1850, the PR-Based SEP Workflow, a process proposal created on 2025-11-20. It is Final and preserved as a historical record, so it does not show later changes.

**1. Discuss the idea first if that helps.** Opening a GitHub Issue for early conversation is optional. The authoritative text always lives in `seps/`, and the issue should link to the file once a pull request exists.

**2. Create the file.** Draft it as `seps/0000-{slug}.md`, with `0000` as a placeholder, and use the required skeleton:

```markdown
# SEP-{NUMBER}: {Title}

- **Status**: Draft | In-Review | Accepted | Rejected | Withdrawn | Final | Superseded | Dormant
- **Type**: Standards Track | Informational | Process
- **Created**: YYYY-MM-DD
- **Author(s)**: Name <email> (@github-username)
- **Sponsor**: @github-username (or "None" if seeking sponsor)
- **PR**: https://github.com/modelcontextprotocol/specification/pull/{NUMBER}

## Abstract

## Motivation

## Specification

## Rationale

## Backward Compatibility

## Security Implications

## Reference Implementation
```

**3. Fill in the header.** Six fields sit under the title line. The creation date goes year, month, day, and each author gives a name, an email address in angle brackets and a GitHub handle. A sponsor is a Core Maintainer or Maintainer who champions the proposal through review. Write "None" in that field while you look for one.

**4. Write all seven sections,** from Abstract through Reference Implementation. Each SEP must include them.

**5. Open the pull request.** When its number is known, amend the commit, rename the file to `{PR-number}-{slug}.md`, and put the number in both the title line and the `PR` field.